**Q: Surely retention rules follow the model that I actually call? My executor isn't a Covered Model, and Claude Opus 5.6 would only be advising.**

The rule follows the advisor as well. In the advisor tool (beta), the executor is the model doing the task and the advisor is the model it consults. Covered Models, such as Claude Opus 5.6, require 30-day data retention unless your organization qualifies to use them with zero data retention, and this applies when the Covered Model sits in the advisor role. If your organization or workspace doesn't meet the requirement, the request fails.

That is the restriction on the tool's zero data retention eligibility. If you can't meet it for Claude Opus 5.6, use Claude Opus 5.5, which isn't a Covered Model and can advise the same executors.